Copying addresses from a vendor's email, an operations lead at a marketing agency typed one with capital letters into her list of approved remote tools for Claude Code. She wondered whether the capitalization would stop it from working, and whether one line could cover many addresses.

A `serverUrl` entry in `allowedMcpServers` or `deniedMcpServers` identifies a remote MCP server by URL and accepts `*` wildcards, even a `*` standing for the entire scheme. The hostname is compared without regard to case, and a trailing dot on a fully qualified domain name is ignored. So this entry matches `https://mcp.example.com/api`:

```json
{ "serverUrl": "https://Mcp.Example.com/*" }
```

The path is treated differently: it remains case-sensitive. If she writes out a specific path rather than `*`, its letters have to match the server's path in case exactly.